**Does Anthropic's Small Business plugin have anything that explains how to handle payouts from card and payment processors at month end?**

It does. The Small Business plugin, published in the GitHub repository anthropics/knowledge-work-plugins, has a skill called month-end-prep, and that skill includes a document titled Payment Processor Settlements Reference. It covers three processors: PayPal, Square and Stripe. For each one it describes the settlement data, meaning the records of money the processor moves or pays out, and lists the key fields to read. A final part sets out the logic, shared by all three processors, for reconciling processor deposits against the bank deposits recorded in QuickBooks. The file is at `small-business/skills/month-end-prep/reference/paypal-settlements.md`; the name mentions only PayPal, but Square and Stripe are in it too.